"Documented in the Agreement or agreed in writing" is the wording Claude is given for defining a customer's instructions in a Data Processing Agreement. It responds to clauses under which the customer may issue binding "instructions", a right that amounts to open-ended operational control over the processor. The definition is prescribed for reviews where the user's company acts as processor, and it appears in the `dpa-review` skill of the privacy-legal plugin in Anthropic's claude-for-legal repository.